**Four discovery use cases that need no tool definitions**

Registry integration, autoconfiguration, reduced-latency retrieval of metadata, and discovery of servers at the domain level can all work without definitions of a server's tools, resources or prompts, which the Model Context Protocol (MCP) calls primitives. These are the core use cases behind MCP Server Cards, the pre-connection metadata format chartered by SEP-2127 (created 2026-01-21, Final, kept as a historical record). Adding primitives to cards was left as an option for a later revision, conditional on safe ways to advertise them becoming available.